# Admin questions: Claude Tag and Grid-shared Slack channels

These questions concern Claude Tag, which brings Claude into Slack, in companies whose Slack Enterprise Grid has channels shared across more than one workspace.

**Claude replies when mentioned in our shared announcements channel. Can I ask it from a different conversation to post there?**

No. From a conversation outside a Grid-shared channel, Claude can't write to that channel. Having all of the channel's workspaces under your one Claude organization doesn't lift the restriction, and neither does the fact that Claude answers direct mentions there.

**Where does the refusal show up, and what does it say?**

Claude declines in the conversation where you asked. The refusal is written in Claude's own words and may differ each time; one reason it can give is "Claude isn't available in channels shared across your Enterprise Grid".

**How do I get the task done?**

Choose a target channel that belongs to a single workspace, or move the conversation into such a channel.

**A colleague in the shared channel sees "Claude can't work with you in this conversation". Ours is the only Claude organization paired in the Grid. What are the options?**

Pairing is the link between a Slack workspace and a Claude organization, and with no other organization paired in the Grid there are two routes. You can add the colleague to a workspace that is already paired to your organization, or you can pair the colleague's own workspace to your organization. Their next mention shouldn't produce the notice.

**Would the answer differ if a second Claude organization were paired in the Grid?**

Yes. In that case, add the colleague to one of your paired workspaces and have them use a channel belonging only to that workspace.